A timestamped name keeps a replacement Secret distinct from the one that holds a leaked connect token on a Helm install of a Claude Enterprise MCP tunnel. If you store the token yourself, read the new one silently into `TOKEN` with `read -rs TOKEN`, then send it over standard input:

```bash
printf %s "$TOKEN" | kubectl -n mcp-tunnel create secret generic "tunnel-connect-$(date +%Y%m%d%H%M)" --from-file=connect-token=/dev/stdin
```

The token lands under the key `connect-token`. You learn the generated name from the output of `kubectl create secret generic`. Substitute your own install name if it isn't `mcp-tunnel`.